Someone prototyping a wedding-speech generator with cURL has to fill in the model's name in the Amazon Bedrock `bedrock-runtime` URL and isn't sure what belongs there.

Bedrock expects an inference profile ID: a prefix, a period, and the base model ID. Joining `global` to `anthropic.claude-opus-5-6` gives `global.anthropic.claude-opus-5-6`, which calls Claude Opus 5.6. The prefix (`global`, `us`, `eu`, `jp` or `au`, depending on the model) sets where AWS routes the request through cross-region inference (CRIS). Claude Opus 5.6 takes `global` and `us`, and its data retention requirement has to be met before calling it.

```bash
eval "$(aws configure export-credentials --format env)"

curl https://bedrock-runtime.us-west-2.amazonaws.com/model/global.anthropic.claude-opus-5-6/invoke \
  --aws-sigv4 "aws:amz:us-west-2:bedrock" \
  -u "$AWS_ACCESS_KEY_ID:$AWS_SECRET_ACCESS_KEY" \
  -H "x-amz-security-token: $AWS_SESSION_TOKEN" \
  -H "content-type: application/json" \
  -d '{
    "anthropic_version": "bedrock-2023-05-31",
    "max_tokens": 1024,
    "messages": [{"role": "user", "content": "Draft a short toast"}]
  }'
```